A C# developer on a hotel housekeeping app types `AnthropicAWS`, the class name a colleague mentioned, and gets no autocomplete match. The fallback plan is hand-written HTTP calls to Claude Platform on AWS.

No fallback is needed, since the Anthropic SDK supports Claude Platform on AWS. The client is known as `AnthropicAWS` and is in beta, but its spelling varies by language:

| Language | Client |
| --- | --- |
| C# | `AnthropicAwsClient` |
| TypeScript | `AnthropicAws` |
| Go | `anthropicaws.NewClient()` |
| Java | `AwsBackend` |
| PHP | `Anthropic\Aws\Client` |
| Ruby | `Anthropic::AWSClient` |
| Rust | `aws::Client` |

For the housekeeping app the name is `AnthropicAwsClient`. Capitalization differs between languages, as Ruby's `AWSClient` and TypeScript's `AnthropicAws` show. The Amazon Bedrock clients, `AnthropicBedrockMantle` and `AnthropicBedrock`, are meant for a different product.